`adata.obsm["protein_expression"]` is where the totalVI reference in the scvi-tools skill of Anthropic's Bio-Research plugin puts the CITE-seq protein matrix, because totalVI expects protein data in the `obsm` slot of a single AnnData object. The reference copies the RNA object, converts the protein matrix with `.toarray()` if that method exists, and saves the protein names in `adata.uns["protein_names"]`.

```python
adata = adata_rna.copy()
adata.obsm["protein_expression"] = adata_protein.X.toarray() if hasattr(adata_protein.X, 'toarray') else adata_protein.X
adata.uns["protein_names"] = list(adata_protein.var_names)
```